**Can I pilot Claude Code's browser sign-in with a single team before rolling it out to everyone on our Entra broker connection?**

Yes, provided your organization has a parent organization. Rather than using **Organization settings > Products > Claude Code**, open the policy of the group you want to test with and go to its **Claude Code** section. There, turn on **Allow sign-in from Claude Code in terminals and IDEs** and **Allow Claude Code to sign in with the browser instead of the Entra broker**. Both switches are needed. They let Claude Code in the terminal, which can't use the operating system's identity broker, sign in through the browser on a connection whose flow is `broker`.